**Can a file affect a plugin's rating just by sitting in the package?**

Three paths do exactly that. For a version that isn't `remote`, the Claude Enterprise Plugins API sets `reach` (its one-word measure of how far a version extends) to `privileged` when it finds any of these:

```
monitors/monitors.json   counts as a monitor
.lsp.json                counts as an LSP server (at the plugin root)
workflows/<any file>     counts as a workflow (folder at the plugin root)
```

A monitor is a background command that keeps running during a session. LSP stands for Language Server Protocol. A workflow is a script that Claude Code can run.

You won't see them in `components`, which leaves out monitors, LSP servers, workflows and app settings. A version with an empty `components` list can be `privileged`, or even `remote`.